`metrics_md` holds a free-text rubric in the hillclimb v2 `state.json`, the file an adapter passes to the eval report renderer on Claude Platform. It sits at the top level, its type is string, and its content is markdown. The field is optional, unlike the separate `metrics` array, which is required.

```json
"metrics_md": "## Rubric\n- Full marks when the answer is correct."
```